Four strings, `"off"`, `"open"`, `"review"` and `"unspecified"`, plus null, are the values that the Claude Compliance API uses for an organization's skill publish policy in Claude.ai. A parser that expects true or false for this setting will misread it. When the policy changes, the value from just before the change goes in `previous_value` and the value from just after goes in `current_value`. In the response of `GET /v1/compliance/activities`, look through the `updates` of a `ClaudeOrganizationSettingsUpdated` activity for the entry whose `type` is `"claude_ai_skill_publish_policy"`.